**The `crm-autopilot` skill**

`crm-autopilot` is a skill in the Claude Small Business plugin, which requires a Pro, Max, Ultra, Team or Enterprise plan. It keeps a CRM up to date from emails, calls and meetings, and it flags deals that have gone quiet. Its default tools include HubSpot, Salesforce, Zoho CRM, Gmail, Google Calendar and Zoom.